# Worked example: enabling file storage on a Docker Compose stack for self-hosted Claude Managed Agents

An operator runs self-hosted Claude Managed Agents on one host with Docker Compose and wants the Files API, a preview feature. The stack uses an extra file, `docker-compose.egress.yml`, keeps the default project name, and has never set `CMA_SANDBOX_MAX_IDLE`.

She prepares her Compose terminal first:

```bash
unset ANTHROPIC_BASE_URL ANTHROPIC_API_KEY ANTHROPIC_AUTH_TOKEN
export COMPOSE_FILE=docker-compose.yml:docker-compose.egress.yml
```

The `unset` matters because Compose would otherwise hand those values to the server, which uses them for model calls. `COMPOSE_FILE` lists every file, so a `docker-compose.override.yml` would belong there too if she had one. A custom project name would be exported as `COMPOSE_PROJECT_NAME`.

After confirming that the host has 1 GiB of memory to spare, she adds this to `compose.config.yaml`, which keeps files in the stack's `files` volume:

```yaml
files:
  store: {backend: directory, directory: {path: /srv/files}}
```

Next she stops her clients and, from a separate terminal, checks that no session is `running`. Idle sandboxes need time to save their memory store files, so the wait is 1 minute longer than `CMA_SANDBOX_MAX_IDLE`. Hers is unset, which makes it 2 minutes. Back in the Compose terminal she runs:

```bash
docker compose stop sandbox
docker compose up -d --force-recreate cma-server sandbox
docker compose logs cma-server | grep 'file store'
docker compose logs sandbox
```

The server log, reporting the store test run at startup, should say `the file store works: the server wrote, read and deleted an object`. The sandbox log should show `sessions get their files under /mnt/session`. Once both checks pass, she starts the clients again. Any later change to `files.store` means repeating everything from stopping the clients onward. She also notes that `docker compose down -v` deletes the `files` volume with every file inside.